`agent.mcp_tool_use` and `agent.custom_tool_use` belong in a Claude Managed Agents confirmation handler just as much as `agent.tool_use` does. Any of these three tool-use event types can arrive with `evaluated_permission === 'ask'`, the value meaning the call needs a client decision through `user.tool_confirmation`. The handler therefore tests for all three types and then for the permission value. In TypeScript:

```ts
for await (const event of stream) {
  if (
    (event.type === 'agent.tool_use' || event.type === 'agent.mcp_tool_use' || event.type === 'agent.custom_tool_use') &&
    event.evaluated_permission === 'ask'
  ) {
    // send user.tool_confirmation for event.id
  }
}
```